**Q: I figured thinking was an opt-in extra. Is Claude Opus 5.6 doing it even though I never asked?**

Yes. Adaptive thinking is always on for Claude Opus 5.6, and the same goes for Claude Fable 5.2 and Claude Sonnet 5.6. Claude Haiku 5.5 supports adaptive thinking too, but it isn't listed as always on. "Adaptive" means the model itself decides how much to think, and you steer that decision with the effort parameter. On the Claude API, effort defaults to `medium` for Opus 5.6, Sonnet 5.6 and Haiku 5.5, and to `high` for Fable 5.2. Set effort explicitly when you want another level.